A machine learning engineer likes putting every relevant document into each request, because he trusts that more than fetching selected excerpts. His datasets keep growing, and he wants to know where this approach ends.

OffDeal's experience shows one ending. Before switching to Claude, the AI-native investment bank used a long-context model from another provider. Anthropic's case study says the team packed the full context into each call to preserve accuracy over RAG (retrieval-augmented generation, in which only retrieved pieces are supplied to the model). The approach worked until OffDeal hit the million-token limit. At that point, API calls simply failed. The ceiling mattered because one OffDeal deal can involve more than a hundred million tokens of relevant information, far beyond a single call. The firm then moved to the Claude Agent SDK, which has context management built in.